The Claude API's Add Federation Rule Workspace endpoint, `POST /v1/organizations/federation_rules/{federation_rule_id}/workspaces`, enables a workload identity federation rule for a workspace, but it refuses rules that have been archived. If the `federation_rule_id` in the path points to an archived rule, the request is rejected with HTTP status 400 and the rule is not enabled for the workspace.